Which build machines are burning through tokens right now? A developer at an animation studio wants that answer in the team's own monitoring stack while artists and engineers are still working in Cowork and Claude Code. Her current workaround is asking people in chat.

Two features fit: Cowork's OpenTelemetry logging and Claude Code monitoring. Both stream per-event telemetry as activity occurs, and that telemetry includes token, cost, and host metadata. The data is pushed to a collector, the receiving service, which the studio runs itself. So she sets up a collector, directs the Cowork and Claude Code telemetry to it, and charts from there. The Compliance API works the other way around, returning retained per-session transcripts on request. If she later needs session content, Anthropic recommends the Compliance API, even though OpenTelemetry logging can also capture prompts and responses.